**Organization settings > Tunnels: the Owner's five steps**

**Organization settings > Tunnels** in claude.ai is where an Owner begins a Claude Enterprise MCP tunnel, once the organization has access to MCP tunnels:

1. Create the tunnel. Its name is permanent.
2. Create a connect token.
3. Copy the **Tunnel ID** (it starts with `tnl_`) and the **Domain** (for example, `abc123.tunnel.anthropic.com`).
4. Create a setup token, unless the engineer uses their own certificates.
5. Give the engineer the ID and domain, and send the tokens through the organization's secrets manager.